**Q: Someone on my team added a connector and I'd love to know who. Does the connector list in the Claude API tell me, and in what form?**

Yes, List Connectors (`GET /v1/organizations/connectors`) reports it in `created_by`, while `updated_by` shows who last changed the connector's own settings. For a member of the organization, both fields hold an object like this:

```json
{
  "email_address": "email_address",
  "name": "name",
  "type": "user_actor",
  "user_id": "user_id"
}
```

`name` and `email_address` are null once the person has left the organization or deleted their account. Check `type` before reading member fields: either field can instead be an `api_actor` (an Admin API key) or null, and `created_by` can also be a `system_actor` (an automated Anthropic process). The Connectors API is in beta and is available only to Claude Enterprise organizations without HIPAA readiness enabled.